**With message threads, can I delete my chat history table?**

*I heard the Claude Messages API can now hold the conversation itself. Great, so I can stop storing transcripts in my database?*

Keep the table. The feature you heard about is message threads, which is in beta. With a thread, the Messages API keeps the conversation, and each later request sends only the new messages instead of the full history. That reduces what you send, but it doesn't replace your storage: a thread is best-effort and short-lived, so your application must still keep the whole conversation itself. You should plan for a thread to expire 5 minutes after the last response that the API stored.